**Is there a ready-made way to turn a week of ad data into something I can hand my team? I keep rebuilding the same recap by hand.**

Yes. Claude Academy has a marketing use case called "Recap your ad performance" that runs in Claude Cowork and takes about 10 minutes. You give Cowork the campaign's data, and the workflow produces five things: a summary of how the campaign performed, a recommendation on what to improve, a recap deck, a digest posted to Slack, and a shared artifact that you can refresh from the underlying data. Cowork reads its inputs from a working folder on your machine and writes the analysis, the deck and the artifact link back to that folder.